The Verification Portal link is the step to postpone when you create a Google Cloud project that must stay free of zero data retention (ZDR) on Claude Models on Google Cloud (Google managed). Create a new project for requests that shouldn't get ZDR, and configure it to meet the 30-day data retention requirement of the models it calls. Then ask your Anthropic account team to keep ZDR off it. Link the project in the portal only after they confirm. A typical use is traffic from ineligible end customers (your own customers) to models that your Platform Zero Data Retention terms cover.